Status update time for a stargazing-guide chatbot: the developer has two result files about lost reasoning on Claude Mythos 5.1 and wants to drop both into the team channel.

Only one may go. Both come from scripts that diagnose preserved thinking, the Claude API check that replayed `thinking` blocks still match the conversation that produced them. The `--json` output of `drop_block_probe.py`, which replays captured requests, holds no message content. It is safe to share after a search for any part of the API key or token.

The output of `prefix_diff.py`, which compares consecutive request bodies, is not safe to share. Its attribution lines quote the changed content, like this:

```text
messages[2] (user) content[1] (text) removed: {"text":"<reminder>Answer in one sentenc...
```

The developer searches the probe's JSON, posts it, and keeps the diff output private.